Which endpoint lets Claude ask for a shell command, and does the choice of model restrict it? The endpoint is `/v1/messages`, which belongs to the Messages API, and all Claude models are supported there. A request gains the capability by carrying a tool named `bash`. Claude then replies with a `tool_use` block naming a command, and the developer's application executes it and returns the output. This feature is the bash tool.